**Admin permissions in custom roles on Claude Enterprise plans**

On Claude Enterprise plans, custom roles include admin permissions for specific administrative areas. Anthropic names billing and privacy as examples of such areas. A member whose custom role carries one of these permissions has access to that area without being made an Owner. Anthropic announced the capability in a Claude changelog entry titled "Grant admin permissions without making someone an Owner," which it filed under the department "IT and admins" and the account type "Enterprise."

Access is set one administrative area at a time, on a tab of the custom role called Admin permissions. The screenshot in the changelog entry shows one such role with two areas set differently:

| Administrative area | Setting shown |
|---|---|
| Billing | "Can view" |
| Analytics | "No access" |

The two rows illustrate the principle. A single role can open one area and keep another closed, so granting access to billing does not mean granting access to every administrative area.

Anthropic gives a two-part reason for the design. In its words, custom roles include these permissions "so fewer people need the keys to everything, and work doesn't have to wait on the few who hold them." The first half concerns how many people hold complete access. The second half concerns delay: when only a few people hold the keys to everything, administrative work can end up waiting for them, and a custom role with the relevant admin permission lets another member into the area involved.